**Argument order for an in-memory upload**

*I can never remember this. My Rust program holds a PDF's contents in a variable and I want to send it to Claude's Files API. Name first or data first? And where does the file type go?*

Data first, name second. The Anthropic Rust SDK constructor for contents held in memory is `Upload::from_bytes`, which takes the bytes followed by a filename. The media type is not one of those two arguments; you chain it on afterwards with `content_type()`, the same call used for uploads from a path.

```rust
use anthropic::Upload;

let upload = Upload::from_bytes(bytes, "report.pdf").content_type("application/pdf");
let file = client.files().upload(upload).await?;
```

The returned `file` has an `id`, which is the value that a message uses to refer to the uploaded PDF.